Answers from an astronomy club's stargazing assistant keep citing forum rumors. The volunteer who maintains it wrote a script that strips unwanted links from finished replies, but by then the agent has already read those pages.

Claude Managed Agents (beta) restricts its web tools with `allowed_domains`, an allowlist set separately on each tool. The name is `allowedDomains` in Java and PHP and `AllowedDomains` in C# and Go. The two lists have different jobs:

- On `web_search`, list the sites you want results from, such as the observatories the club trusts.
- On `web_fetch`, list only the sites the agent needs.

Give both tools a list. A firewall around a self-hosted sandbox is no substitute, since the web tools run on Anthropic's servers and the firewall does not limit them.